Previews and deployment of WordPress projects built with Claude can involve WordPress Studio. The Claude plugin that works with WordPress Studio for these two purposes is Build with WordPress, which is listed in the marketplace on claude.com as a way to craft production-grade WordPress sites and applications. Its listing states the point in one line: "Works with WordPress Studio for previews and deployment."